**Fields of `request_counts`**

`request_counts` breaks down the requests in a Claude Message Batch by state. Its `processing` field counts requests that are still being worked on, and four more fields count requests by result type: `succeeded`, `errored`, `canceled` and `expired`. The object is part of the batch returned by the Message Batches API, including by `messages/batches/retrieve`. A newly created batch of two requests looks like this:

```json
"request_counts": {
  "processing": 2,
  "succeeded": 0,
  "errored": 0,
  "canceled": 0,
  "expired": 0
}
```